When a newsroom editor closes a fact-checking tab, the Go backend tells the running agent to halt. A one-line helper from the SDK used to create that signal, and it has disappeared in Go SDK v2, the release for API version `2026-10-21`.

The helper was `BetaManagedAgentsEventParamsOfUserInterrupt`, a constructor for a Claude Managed Agents (beta) event union. Its only argument was `type_`, a one-value field that is now a constant, so the constructor was removed. Set the union's field to a pointer to the empty struct instead:

```go
anthropic.BetaManagedAgentsEventParamsUnion{
	OfUserInterrupt: &anthropic.BetaManagedAgentsUserInterruptEventParams{},
}
```

The struct's type marshals as its one value when left out. Three other constructors took only `type_` and are replaced by the same pattern on their own unions:

- `BetaManagedAgentsCredentialNetworkingParamsOfUnrestricted`
- `BetaOutputBehaviorParamOfCreateNew`
- `BetaManagedAgentsMultiagentRosterEntryParamsOfBetaManagedAgentsMultiagentSelfs`